An admin setting up Claude Tag doesn't need to add domain entries for `pypi.org` or `registry.npmjs.org`, because a Slack channel can already reach hosts like these. They belong to a documented set of package registries and developer hosts that a newly created environment, the sandboxed compute configuration for the channel's sessions, allows from the start. The network access level behind that behavior is named **Limited access**, and new environments begin at it.